Seeing a refund or an amount owed while still working through tax information is the experience promised for one tool set in the Claude marketplace. The listing invites users to "start with a simple tax estimator that guides you through the info you need and see your refund or amount owed as you go." This estimator belongs to the Intuit TurboTax plugin for Claude.